**zoom-meeting-sdk-windows: 2026 authentication requirement**

The zoom-meeting-sdk-windows skill, in the partner-built Zoom plugin of anthropics/knowledge-work-plugins, flags an authentication change for the Zoom Meeting SDK. According to the skill, beginning March 2, 2026, apps joining meetings outside their own account must be authorized. It names three tokens, and an app uses one of them: an App Privilege Token (OBF), a ZAK token (Zoom Access Key), or an On Behalf Token. Each is passed in JoinParam, as `app_privilege_token`, `userZAK` or `onBehalfToken` respectively.